**Release-status audit: beta, research preview or neither?**

An engineer documenting an application's dependencies wants the release stage of four Claude Platform features, as reported in September 2026, and the opt-in for each.

*Cache diagnostics: out of beta.* On September 23, 2026 it left beta on the Claude API. The `cache-diagnosis-2026-04-07` header can be deleted, though removal is not urgent, because requests that send it work as before. What must be present is the `diagnostics` object on the Messages request.

*Inline tool definitions: beta.* This arrived on September 22, 2026 on the Claude API and needs the `inline-tools-2026-09-15` header. A `tool_addition` block in a mid-conversation system message carries `tool: {"type": "tool_definition", "definition": {...}}`. That allows a new tool, a changed schema or a newer server tool version while `tools` stays unedited and the prompt cache stays valid. The header also covers adding and removing tools by reference.

*Fast mode for Claude Opus 5.5: research preview.* It became available on September 22, 2026 on the Claude API. The model itself launched more widely that day, on the Claude API, Claude in Amazon Bedrock, Claude Platform on AWS, Claude Models on Google Cloud (Google managed) and Claude in Microsoft Foundry. The fast mode announcement named only the Claude API.

*Claude in Chrome transcripts in the Compliance API: beta.* On September 18, 2026 the local session endpoints began returning these transcripts for Claude Enterprise organizations, under the `product_surface` value `claude_in_chrome`. An existing Compliance Access Key with the `read:compliance_user_data` scope gives access.